Turning a Node MCP server into a single installable `.mcpb` file, one that runs without Node on the user's machine, takes three commands: an install, a bundling step that writes `src/index.ts` out to `server/index.js`, and a pack.

```bash
npm install
npx esbuild src/index.ts --bundle --platform=node --outfile=server/index.js
npx @anthropic-ai/mcpb pack
```

Native dependencies sometimes will not bundle with esbuild, and in that case the whole `node_modules` folder can be copied into the package. This recipe is the Node build pipeline from build-mcpb, a skill in the mcp-server-dev plugin of the anthropics/claude-plugins-official repository.